**Q: We're about to turn on `allowManagedModsOnly` for Claude Code. Couldn't someone get around it by loading a mod from a local folder, or by asking Claude to write one on the spot?**

Neither route works. Once `allowManagedModsOnly` is set in managed settings, the built-in guard (the policy mod that Claude Code loads before any user-installed mod) refuses all of these:

- a mod inside a plugin that only the user enabled
- a mod loaded from a directory with `--plugin-dir`
- a mod that Claude wrote during a session

The local folder is the second case and the mod written on request is the third. A mod here means a plugin that runs code inside Claude Code with the user's permissions. Mods that count as your organization's aren't checked and still run.